It is Friday afternoon and Hannah, an engineering manager, leaves for a week in an hour. She wants one Slack message that briefs her stand-in and takes care of questions. She works from her own channel with Claude Tag, Claude in Slack, so she addresses the message to `@Claude`, names her cover, states where each project is, and closes with instructions:

```text
@Claude I'm out next week and Marta is covering. Where things stand: the billing migration is waiting on legal, the dashboard rebuild is paused until the design review closes, and the onboarding runbook is pinned in this channel. Leave the pricing config alone until I'm back. While I'm out, when anyone asks here, answer from this message and the channel's history. Pause this channel's scheduled posts until I say I'm back.
```

She pins the message after posting it.